Pydantic v2, as summarized in the Python MCP Server Implementation Guide of Anthropic's mcp-builder skill, calls for three substitutions in input-validation code. Use `model_config` in place of a nested `Config` class. Use `field_validator` in place of `validator`, which is deprecated. Use `model_dump()` in place of `dict()`, which is also deprecated.